When code moves from single Claude Messages requests to the Message Batches API, the instruction for handling mismatched thinking blocks travels with each individual item. A thinking block is mismatched when it fails the prefix check, meaning that what came before it differs from what it recorded. A Messages request holds the instruction in `thinking`, and a batch item nests it one level deeper, as `block_binding` in `params.thinking`. The related beta is `thinking-binding-controls-2026-08-01`.

```json
{"params": {"thinking": {"type": "adaptive", "block_binding": {"prefix_mismatch_behavior": "error"}}}}
```